**Q: With `Create*`, `Delete*` and `Archive*` denied, how did a test role on Claude Platform on AWS manage to add a new credential to a vault?**

It used `UpdateVault`. Adding a credential is `POST /v1/vaults/{id}/credentials`, and AWS IAM authorizes that route with `aws-external-anthropic:UpdateVault`, which none of your three wildcards match. The same action covers deleting and archiving a credential, so the role can still do those things too. To block every write route under `/v1/vaults`, deny all four vault write actions:

```text
aws-external-anthropic:UpdateVault
aws-external-anthropic:CreateVault
aws-external-anthropic:ArchiveVault
aws-external-anthropic:DeleteVault
```